**Q: Could someone spell out the calls for Claude Tag bundle targets in Rust, with what each one gives back?**

The Anthropic Rust SDK exposes them on the beta resource `client.beta().organization().claude_tag().bundles().targets()`. Two methods work on the collection at `/v1/organizations/claude_tag/bundles/{bundle_id}/targets`: `create(TargetCreateParams)` is a `POST` returning `BetaClaudeTagBundleTarget`, and `list(TargetListParams)` is a `GET` returning `Page<BetaClaudeTagBundleTarget>`. The other two work on one target at `/v1/organizations/claude_tag/bundles/{bundle_id}/targets/{target_id}`: `retrieve(TargetRetrieveParams)` is a `GET` returning `BetaClaudeTagBundleTarget`, and `delete(TargetDeleteParams)` is a `DELETE` returning `BetaClaudeTagDeletedBundleTarget`. Targets have no `update` method.

```rust
// params: TargetRetrieveParams
client.beta().organization().claude_tag().bundles().targets().retrieve(params).await
```